A C# warehouse tool uses Claude's beta agent and session classes. After its developer upgrades the `Anthropic` package to 13.0.0, for API version `2026-10-21`, the build fails on many small enums, and he needs to know where to look.

In v12, a `required` property with one possible value had an enum with a single member, such as `BetaManagedAgentsTextBlockType.Text`. In v13 of the C# SDK these properties are a `JsonElement` that the constructor fills in, the way `TextBlockParam.Type` already worked.

Nearly all of them are the `Type` property of a class under `Anthropic.Models.Beta`, in `Agents`, `DeploymentRuns`, `Deployments`, `Dreams`, `Environments`, `MemoryStores`, `Sessions`, `UserProfiles` and `Vaults`. Code that uses those areas is where most of the edits fall. The JSON sent and read stays the same.